**A colleague told me the PayPal connector for Claude includes a tool for accepting a dispute claim, on top of viewing disputes. Is that true?**

Your colleague is right. The PayPal MCP server in the Claude marketplace lists three dispute tools: `list_disputes`, `get_dispute` and `accept_dispute_claim`. The names of the first two point to lookups, one for listing disputes and one for retrieving a single dispute. The third, `accept_dispute_claim`, is named for an action, which is accepting the claim in a dispute. That mix of viewing and acting fits the listing's statement that the server lets AI assistants both access and manage PayPal information programmatically.